Full contents of elicitation requests and hook answers no longer appear in MCP server logs from Claude Code 2.1.327 onward; only their mode, action and field names are written. The release made a second change involving hooks. During plugin evaluation, deny rules take precedence over a plugin's permission hook, and calls that the hook allowed are flagged. The command concerned is:

```bash
claude plugin eval
```